**`assume_role` on Claude apps gateway Bedrock upstreams**

`assume_role` is an option for Bedrock upstreams of the Claude apps gateway, added in Claude Code 2.1.281. With it, the gateway makes its calls to Amazon Bedrock as an IAM role that it assumes through STS. The role can be in another AWS account if needed. Using one session per developer is optional.